**Checking an address before you add it to an MCP tunnel**

`http://10.0.12.7:9000` is a valid address for a server behind a Claude Enterprise MCP tunnel, while `http://10.0.12.7:9000/mcp` is not, because a path isn't allowed after the port. An address that begins with `https://` brings one more requirement: the proxy settings must supply `include_system_cas` or a mounted `ca_file`. The label that you attach to the address follows its own rule, so `team-docs` works but `Team_Docs` doesn't, since capitals and underscores fall outside lowercase letters, digits, and hyphens. That label and address together form a route, and a Docker Compose tunnel stack needs one or more of them.